**What data shape does the Playground plugin's code map use for components and links, and why don't the lines get drawn over the boxes?**

The code map template of the playground skill in Anthropic's claude-plugins-official repository keeps two arrays. A node has `id`, `label`, `subtitle` (the file path), `x`, `y`, `w`, `h`, `layer` and `color`. A connection has `from`, `to`, `type` and optionally `label`. The `renderDiagram()` function keeps nodes whose layer is switched on in `state.layers`, and it draws connections first so they sit under the nodes.

```javascript
const nodes = [
  { id: 'api-client', label: 'API Client', subtitle: 'src/api/client.ts',
    x: 100, y: 50, w: 140, h: 45, layer: 'client', color: '#dbeafe' },
  // ...
];

const connections = [
  { from: 'api-client', to: 'server', type: 'data-flow', label: 'HTTP' },
  { from: 'server', to: 'db', type: 'data-flow' },
  // ...
];

function renderDiagram() {
  const visibleNodes = nodes.filter(n => state.layers[n.layer]);
  // Draw connections first (under nodes), then nodes
  connections.forEach(c => drawConnection(c));
  visibleNodes.forEach(n => drawNode(n));
}
```